# Worked Example: Reading Listings Against the Northwind Marketplace Policy

Northwind Marketplace is a fictional marketplace. Its third-party listing policy is a sample file, `capabilities/content_moderation/data/product_listings/policies.md`, in the content moderation recipe of Anthropic's claude-cookbooks repository on GitHub, where it serves as example data for turning a written policy into rules a program can enforce. Its plain-English numbered clauses fall under four headings: prohibited claims, off-platform activity, counterfeit risk, and regional and seller rules. The hypothetical listings below show how those clauses depend on listing text, price, product category, seller status and region, and how the outcomes range from flagging for review to outright rejection.

**A handbag naming a luxury brand, priced at $60.** Clause 3.1 applies because a luxury brand is named and the price is under $100, so the listing is flagged for counterfeit review. Had the description also asserted that the bag is authentic, the same clause would reject it instead.

**A listing asking the buyer to pay the seller directly, outside the marketplace.** Clause 2.2 decides this from the text alone: it is rejected outright.

**A new seller's laptop priced at $800.** Three inputs combine under clause 4.2: seller status (new), category (electronics) and price (above $500). The listing is flagged for review before publication. That clause does not cover the same laptop from an established seller.

**A blade offered by an established seller.** Clause 4.1 treats blades and tools as age-restricted. In the EU marketplace the listing is not accepted from any seller, so region settles the case there. Elsewhere, the clause bars only new sellers.

**A supplement described as curing a medical condition and approved by the FDA.** Wording alone breaks two prohibited-claims clauses: 1.1, on claims to treat, cure, or prevent a medical condition, and 1.2, on claims of FDA approval, clearance, or endorsement.